# Decision guide: choosing a `jwks` mode for a federation issuer

A federation issuer is an OIDC identity provider that Anthropic trusts for workload identity federation in your organization. You create one with the Claude API's beta endpoint `POST /v1/organizations/federation_issuers`. Anthropic needs the issuer's signing keys, its JWKS, to verify signatures, and the `jwks` field says where they come from. Its `type` selects one of three shapes.

| `type` | Source of the keys | Is the issuer URL fetched? |
|---|---|---|
| `discovery` | The issuer's OIDC discovery document | Yes, when no `discovery_base` is set |
| `explicit_url` | A fixed JWKS URL | No |
| `inline` | A static key set that you provide | No |

**Is the issuer URL publicly reachable over HTTPS?** Then `discovery` works, and you can omit `jwks` altogether because OIDC discovery is the default. Discovery without a `discovery_base` requires that reachability, since Anthropic has to fetch the discovery document.

**Do the keys live at a known, fixed endpoint?** Choose `explicit_url`. The issuer URL then serves only as the value matched against the JWT's `iss` claim.

**Should Anthropic make no network fetch for keys?** Choose `inline`. Send an object with `type: "inline"` and `keys`, an array holding one or more JWK objects. The issuer URL is again only compared with `iss`.

The choice also affects what you see in `poll_status`, the field that reports the live state of Anthropic's JWKS polling. It is typically null for inline-key issuers, which have no polling. A null can also mean that the status is temporarily unavailable or that polling has not started yet. Both single-issuer retrieval and list responses populate the field, and archived issuers are included.